**Select (g) and commit wave (h) in the math-proof siege skill**

The select step of `/math-proof:siege` launches one `math-proof-judge` sub-agent with the SELECT BRIEF. That judge produces up to MAX_COMMIT query files named DIR/r3_q{k}.md and exactly one DIR/r3_verify.md, where DIR is the run directory. The commit wave comes next: every r3_q file plus r3_verify.md runs as one wave of workers. There is no screen step for this wave. Select belongs to the FULL proof tail; the SHORT tail skips it and has no r3_q files.